**Q: If I subscribe to a paid Claude plan, where can I use it? I switch between my laptop and my phone all day.**

A paid Claude plan gives you access to Claude on the web, on desktop, and on mobile, so your laptop and your phone are both covered. On the laptop you can use either the web or the desktop option. Keep in mind that calling Claude models from your own code is a different product. That kind of access comes through the Claude Console, Anthropic's developer platform for API keys, and Claude API usage is billed separately from the paid plan.